"Claude already asks them for consent, so we can skip ours," argues a developer at a comic shop's subscription service. The shop wants readers to register while they add its connector in Claude.

Sign-up from a connector has two consent pages, and they cover different things. On Claude's approval page, the reader approves the shop's sign-in request, which goes to `auth.claude.com` and asks who the reader is. On the shop's own permission screen, the reader allows an OAuth client, such as Claude, to access their account with the shop.

The permission screen is a prerequisite, so the shop needs it in place before building the flow. Claude's page doesn't replace it. Signing in with Claude is a Beta Service: endpoints, parameters and behavior can change, and it might not be suitable for production use.